A media producer broadcasts monthly town halls that are hosted from a Zoom sub account. He wants software to set up and control the broadcast, and to reuse last month's meeting as the pattern for the next one.

The classic OAuth scope `meeting:master` covers both needs. It is the permission for viewing and managing a sub account's user meetings, and the Zoom plugin for Claude (anthropics/knowledge-work-plugins) lists its APIs in a classic scopes reference. Three concern livestreams:

- Get livestream details
- Update a livestream
- Update livestream status

Two concern templates:

- List meeting templates
- Create a meeting template from an existing meeting

The producer's software reads and changes the stream with the first group. It turns last month's town hall into a template with the create API and finds it again with List meeting templates.